A founder of a listings site plans to use one Claude model for all moderation work and worries about what happens as submissions grow. The content moderation pipeline in the Claude Cookbook guide "Content policy enforcement with Claude" picks a model per stage according to how often the stage runs.

Extraction, the Python function `pipeline.extract_fields`, reads a piece of content and returns typed fields. It makes one Claude call per piece of content, so it scales with volume and uses Sonnet. Compilation, `pipeline.compile_policies`, turns the written policy into JSON rules. It runs only once per policy change, so it uses Opus. The verdict itself comes from a rule engine that never calls a model. For the founder, more listings mean more Sonnet extraction calls, while Opus runs again only when the policy changes.